**Can I keep Claude's GitHub connector read-only without the hassle of registering a GitHub App?**

Yes. When you add GitHub's remote Model Context Protocol (MCP) server as a custom connector, enter the base URL `https://api.githubcopilot.com/mcp/` and add a request header. Choose **Custom header** and enter:

```
Name:  X-MCP-Readonly
Value: true
```

GitHub's server then limits the connector to its read-only tools for everyone who uses it.

For a GitHub connector that's already added, there's a per-person route instead. Each person can open the connector's page and set the write tools to **Blocked** under **Tool permissions**, which stops Claude from using them.